**Q: When a study simply runs to its planned end, what does Anthropic's clinical-trial-protocol skill count as "closed"?**

For planned completion, as distinct from early termination, the clinical-trial-protocol skill in the anthropics/life-sciences repository lists eight steps under protocol Section 10.2. The last participant completes the last visit. All data are collected and entered, and all queries are resolved. The database is locked, and the statistical analysis is performed. A final study report is prepared, close-out visits take place at all sites, and the study records are archived. Together these steps make up what the skill calls study closure.